Daniel produces a podcast recorded over Zoom and is tired of checking by hand whether an episode's recording and transcript are ready. The engineer helping him also wants to keep a staff list in step with the Zoom account's users.

Both needs map to common webhook events listed in the webhook server example of the partner-built Zoom plugin:

| Event | Description |
|---|---|
| `recording.completed` | Cloud recording ready |
| `recording.transcript_completed` | Transcript ready |
| `user.created` | User created |
| `user.updated` | User updated |
| `user.deleted` | User deleted |

The recording and the transcript have separate events, so Daniel's server handles `recording.completed` for the cloud recording and `recording.transcript_completed` for the transcript. The staff list follows `user.created`, `user.updated` and `user.deleted`. For downloading recordings from webhook events, the example points to the plugin's Recording Pipeline document, `recording-pipeline.md`.